Analysts at a firm already use Anthropic's valuation review plugin in Cowork. An engineering lead wants to run the same work behind the firm's own workflow engine, and he worries that this means maintaining a second, separately written agent that drifts from the first.

In the anthropics/financial-services repository, the Valuation Reviewer managed-agent template has the same source as the `valuation-reviewer` Cowork plugin. Its directory, `managed-agent-cookbooks/valuation-reviewer`, is the Managed Agent cookbook for `POST /v1/agents`.

The cookbooks README explains why the two stay aligned. Every agent in the repository ships both as a Cowork plugin and as a Claude Managed Agent template, and each cookbook directory is a deploy manifest that references the canonical system prompt and skills from the matching plugin. The README's summary is "Same agent, same skills — pick your surface."